Before every webinar write-up, Jonas copies old blog posts into a chat, hunts for brand files, and checks the editorial calendar so he doesn't repeat a planned topic. The copying takes longer than the writing.

Connectors in Claude Cowork replace it by letting Claude work directly with his systems. Jonas adds one connector for each tool he wants Claude to use, and he controls permissions and access. Three tools suit webinar repurposing:

- **HubSpot** lets Claude read published blog posts, so the new draft matches the live voice and structure.
- **Google Drive**, which is optional, lets Claude write long-form drafts to Docs for review and pull brand assets from Drive.
- **Notion**, also optional, lets Claude read the content calendar, so the angles don't duplicate what is already scheduled.